**Q: If I escalate from Sonnet to a more capable Claude model mid-conversation, does the earlier thinking come along?**

Check the pair, because even a move to a more capable model can drop the reasoning. Preserved thinking determines which earlier thinking blocks a model can use, and among the models that have it, the two Sonnet versions differ.

Claude Sonnet 5.6 blocks are readable only by Sonnet 5.6 and Claude Opus 5.6. Escalating to Claude Fable 5.2, for instance, loses them for that request.

Claude Sonnet 5.5 blocks are readable by Fable 5.2, Claude Mythos 5.2, Opus 5.6, Claude Opus 5.5, Sonnet 5.6, and Sonnet 5.5. Claude Fable 5.1, Claude Mythos 5.1, and Claude Haiku 5.5 can't read them.